A product manager who wants product numbers examined for trends, with insights that can be acted on, can type a slash command followed by either a time period or a metric to concentrate on. The command takes this form:

```
/metrics-review $ARGUMENTS
```

It runs metrics-review, a skill that Anthropic publishes inside the Product Management plugin of the anthropics/knowledge-work-plugins repository on GitHub.